The winner of an eval hill-climb is the version of a Claude-powered app that scored best on the test split, and the codebase is put at that version when the loop ends. Its result is headlined as the test-score delta against the baseline, the starting point. The per-round runs have already produced both scores. Two setups differ: with no split the whole-set delta is labeled **directional**, and a three-way split requires running the held-back test slice on baseline and winner.